`slab/` and `safeguards-data/slab/` are the bucket paths to watch after selecting storage for an Enterprise Frontier Safeguards (EFS, beta) workspace on Claude Platform on AWS. Once the first new object lands under either one, wait 10 minutes. Until then, send only test requests with no sensitive data. Before the bucket selection takes effect, Sealed Safety Data (encrypted prompts, responses, and model reasoning) might go to Anthropic-managed storage. A new workspace isn't exempt, and neither is an organization with a Legacy Zero Data Retention (ZDR) arrangement.